**Reports V2(CX Analytics) tag in the Zoom Contact Center API**

"Reports V2(CX Analytics)" is one of 25 tags, or endpoint groups, in the Zoom Contact Center API reference that ships with the partner-built Zoom plugin in the anthropics/knowledge-work-plugins repository. The tag holds 11 operations, and each of them uses the GET method. Eight return historical datasets, two return historical logs, and one lists operation logs. The reference mirrors the official Zoom API Hub OpenAPI document for Contact Center, and its paths are relative to the base URL `https://api.zoom.us/v2`.